At a design studio, several freelancers share one workstation whose login is simply "studio". Each signs in to Claude Desktop through the company's gateway with a device code, but the app shows "studio" for all of them. Nobody can tell at a glance whose account is active.

Claude Desktop v1.37937.0, released on 2026-08-25, changed this on third-party (3P) deployments. Gateway device-code sign-in began showing the signed-in account's email instead of the computer's login name. The change applies when the gateway returns an email, so two things have to be true. The workstation needs v1.37937.0 or later, and the gateway needs to return the account's email. If the app still shows the login name after updating, the studio's administrator should check what the gateway sends back.